A runbook draft for an e-learning platform has a line that looks harmless: "Step 2: refresh the credential shown on the admin page, then deploy the new version." The runbook covers the connection that lets instructors ask Claude about course enrollment.

That line should be deleted. The connection is an MCP tunnel in Claude Enterprise that already runs release 3.0.0 or later, and its page in **Organization settings > Tunnels** shows a **Beta token**, as happens when a tunnel was upgraded from an alpha release. Rotating a Beta token disconnects the tunnel clients that use it.

On release 3.0.0 or later, leave the Beta token as it is during an upgrade. Verify the release, prepare it, apply the change, and test the tunnel with a tool call, all without rotation.